A local history society keeps 650,000 words of interview transcripts. Its volunteer developer remembers a rule of thumb that a million tokens holds about 750,000 words, and plans to send the entire collection to Claude Fable 5.2 in one request.

That rule applies to models before Claude Opus 4.7. The current Claude tokenizer, the component that splits text into tokens, was introduced with Claude Opus 4.7, and on it 1M tokens is roughly 555k words or 2.5M Unicode characters. Claude Fable 5.2 (`claude-fable-5-2`) has a 1M-token context window, so 650,000 words is about 95,000 words too many. The collection needs to be divided across at least two requests. A size check in the app should use the 555k-word or 2.5M-character figure, with some margin because both are approximations.